**Terminal one-liner for what an agent session has in its files?**

*On call tonight. I have a Claude Managed Agents session ID in `$SESSION_ID` and `ant` installed. Command, please.*

Use the files listing with a scope filter and an explicit beta flag:

```bash
ant beta:files list --scope-id "$SESSION_ID" --beta managed-agents-2026-04-01
```

`--scope-id` narrows the Files API listing to that one session. The `--beta managed-agents-2026-04-01` part must be there as well, because a session-scoped listing requires the Managed Agents beta header even though the Files API is out of beta. The word `beta` in `beta:files` does not stand in for the flag, so add it yourself each time you run the command with `--scope-id`.